Two scripts sit in the same repository at a crossword publisher. One generates clue drafts and uploads puzzle files to Claude Platform on AWS, and the other makes only administrative calls. A new hire asks whether both must say which workspace they are acting on.

The answer depends on the kind of call. On Claude Platform on AWS, the `anthropic-workspace-id` header tells the service which workspace a request targets. It is required on inference and resource requests, including calls to the Messages API, the Models API, the Files API and the Claude Managed Agents endpoints. The clue script therefore needs it on both its message calls and its file uploads. Requests to the Admin API don't require the header, so the administrative script can omit it. The Claude Platform on AWS SDK client, which is in beta, handles this header itself.